**Six moments when the Kemory Plugin acts**

A session's start and end, the submission of a prompt, the points just before and just after a tool call, and the moment Claude finishes responding are six events that trigger hooks. In that order, the hooks are named SessionStart, SessionEnd, UserPromptSubmit, PreToolUse, PostToolUse and Stop. All six are included in the Claude marketplace plugin for cross-session memory called the Kemory Plugin.